A stored `true` on a Slack workspace or an unapproved channel remains after an owner switches the organization's Claude default off, so it must be removed for the default to be inherited. Sending `null` (`None` in the Python SDK) does that:

```python
client = anthropic.Anthropic()

workspace = client.beta.organization.claude_tag.slack_workspaces.update(
    "slws_011CZkZnWa7xPc3uJfZe5LgT",
    settings={"enabled": None},
)
```

Once this is done, a channel that invites Claude later also takes the default, and Claude stays off in it. Checking every channel and workspace and clearing `enabled` this way is the audit, the final step in limiting Claude Tag to approved channels with the beta, Claude Enterprise-only Claude Tag API.